Making a conversation fit the context sometimes means condensing its history into a summary, and Claude Managed Agents reports each time this happens. A developer reviewing a session's events can learn both that the history was summarized and how much material was squeezed. The amount is conveyed by `pre_compaction_tokens`, and the event that carries it has the type `agent.thread_context_compacted`.